For designing and running chaos experiments and then getting an explanation of how a run went, the Claude marketplace has a plugin whose listing names both tasks. That listing also covers exploring one's systems and assessing how reliable a service is. All four activities take place in Steadybit, and the plugin shares that name: Steadybit, found at claude.com/marketplace/plugins/steadybit.